Registration for a summer camp opens soon, and the developer of its Claude-based parent support chat has a review checklist with a single line: "doesn't say anything rude." Anthropic's customer support agent guide offers a fuller list of seven steps for strengthening input and output guardrails, the protections around what users send and what the bot answers:

1. Reduce hallucination with fact-checking mechanisms and citations.
2. Cross-check responses against company policies and known facts.
3. Avoid contractual commitments that the agent is not authorized to make.
4. Mitigate jailbreaks with methods such as harmlessness screens and input validation.
5. Avoid mentioning competitors' products or services.
6. Increase output consistency, so that style and character hold in long interactions.
7. Remove personally identifiable information (PII) from responses unless it is explicitly required and authorized.